**Q: In a context breakdown for a Claude agent, how do you tell file reads apart from other tool results?**

The Claude Cookbook's context engineering notebook uses size as a heuristic. Any `tool_result` body longer than 5,000 characters is counted as a file-read result, and everything else is counted as another tool result. Bodies that aren't strings are serialized with `json.dumps` first so they have a length to measure. In Python, for a `tool_result` content block named `block`:

```python
body = block.get("content", "")
body = body if isinstance(body, str) else json.dumps(body)
key = "File-read results" if len(body) > 5000 else "Other tool results"
```

The check looks only at length, never at which tool ran. In the notebook's baseline research run (March 20, 2026), it put 8 blocks under file reads and 2 under other tool results, matching eight reads and two notes.